Employees at an engineering firm log in to company systems with hardware security keys and passkeys. Before rolling out Claude, the identity administrator worries that a sandboxed app won't reach those keys and that staff will need a second set of credentials.

In-app AWS sign-in in Claude Desktop on third-party inference (3P) with Amazon Bedrock avoids that problem. With this approach, users sign in through IAM Identity Center from a **Sign in with AWS** page and approve in the browser. The browser flow runs on the host, outside the sandbox. It therefore draws on the identity-provider session that the user already has, along with any security keys or passkeys configured on the device. Staff at the firm can approve the sign-in with the keys they already carry.